Whether US-only Claude inference adds exactly 10 percent comes down to which offering runs it. Partner-operated platforms, namely Amazon Bedrock and Claude Models on Google Cloud (Google managed), have independent regional pricing, so their own price lists are the ones to check. Three other routes follow Anthropic's data residency pricing for Claude 4.6 and later models: Claude Models on Google Cloud (Anthropic managed), Claude Platform on AWS and the first-party Claude API. Each of those bills the 1.1x multiplier.